# Preparing a customer's cap for a high-volume week

A customer plans to push thousands of documents through your app in parallel, billed to its own Claude organization with Linked billing (Claude Platform OAuth, beta). Your app can't read the customer's spend cap, which is the monthly US dollar limit on what the app can bill them, so walk through these points together beforehand.

**Estimate at list prices.** The cap counts token costs and web search fees before any negotiated discount. A customer who sizes the cap from a discounted budget can be cut off while the real bill is still below that number.

**Change the cap ahead of the run.** An edit takes about a minute to apply. The Claude Console accepts whole dollars only, from $0 USD, which blocks every request, up to no practical maximum once your app is live.

**Check the default before removing the cap.** A member with the Admin or Billing role can click the app on the Linked platforms page, choose **Edit spend cap**, and then **Remove cap**. The app then inherits the customer's default cap if one exists, and has no cap otherwise. A low default could be tighter than the cap just removed. It is adjusted under **Default spend cap** with **Set default** or **Edit**.

**Explain that the cap isn't an exact ceiling.** The request that crosses it is served, and requests in progress complete. Heavy concurrency widens that overshoot.

**Agree on a response to refusals.** Once the cap is reached, requests fail until the customer raises or removes it, or until 00:00 UTC on the first day of the next month.